Fetching every permission of an RBAC Role through the Anthropic Terraform provider (public beta) needs no extra setting, because the `anthropic_rbac_role_permissions` data source retrieves all items by default. A value of 0 for the limit has the same effect as leaving it out. To cap how many items come back, set the optional number argument `max_items`, as in this example with a cap of 10:

```hcl
data "anthropic_rbac_role_permissions" "example" {
  rbac_role_id = "<ID of the RBAC Role>"
  max_items    = 10
}
```